When a Claude Managed Agents session mounts a GitHub repository with correctly placed skills under `.claude/skills`, yet the agent loads none of them, the agent's tool configuration is one thing to check. Discovering skills in a repository relies on a single tool from the agent toolset, one that is on by default and blocks repository skill loading when switched off. That tool is `read`. This applies to the Managed Agents beta.